**Where the question, the document and the citation switch go**

To ask Claude about a document and receive supporting quotes, an app using the Claude API builds its message as a list of blocks. The question is plain text, so it belongs in a text block:

```python
{"type": "text", "text": "Can I return a blender I already opened?"}
```

The material Claude should answer from, whether a PDF or plain text, is sent in a document block. Quotes come back once that document block includes one more entry, which in Python is written `"citations": {"enabled": True}`. With several documents, each block gets that entry.